The prompt `financial_dashboard_prompt`, in the Claude Cookbook's Python notebook "Claude Skills for financial applications" (October 15, 2025), instructs Claude's Excel Skill (`xlsx`, run with `claude-sonnet-5-5`) one sheet at a time. It opens with the number of sheets, names each one, lists rows or metrics, and spells out formulas, formatting and the chart. This excerpt shows the first sheet, "P&L Summary"; the second is "Key Metrics".

```text
Create a financial dashboard Excel workbook with 2 sheets:
Sheet 1 - "P&L Summary":
- Add a Total column with SUM formulas
- Add a row showing profit margins (Net Income / Revenue)
- Apply currency formatting and bold headers
- Add a simple bar chart showing quarterly revenue
```